**Q: We renewed our private root CA and cross-signed it with the old one. After a Claude Desktop update, Chat and Cowork on our Macs fail with certificate errors at the gateway. What's the fix?**

In third-party deployments, Claude Desktop v4.23118.0 (2026-11-05) changed Chat and Cowork on macOS and Linux to ignore cross-certificates between old and renewed private root certificate authorities (CAs). If the issuing CA of your gateway or proxy names one of them by serial number, requests can fail with a certificate error. To fix it, put both roots and that issuing CA in the certificate store, then restart Claude.